Content that Claude goes back to again and again in one bundled file of an Agent Skill is a candidate for moving into the main `SKILL.md` file, and the author should weigh that move. The name for this signal is overreliance on certain sections. A file that Claude leaves untouched raises other questions: whether the Skill needs it at all, and whether the main instructions point to it clearly enough. That second signal is called ignored content.